`schema_enforcement_failed` is a Claude API stop reason meaning that the output didn't match the schema the developer supplied. It appears in rare cases, on models later than Claude 5.5, for a response that uses structured outputs or strict tool calls. Before switching to such a model, developers should handle this stop reason in their code and update their SDK.